Workspaces are the unit of control for Enterprise Frontier Safeguards (EFS, beta) on Claude Models on Google Cloud (Anthropic managed). After you turn EFS on for one, every request to every model in it is covered, so mixed traffic calls for separate workspaces. The Default Workspace is excluded. In the Claude Console, an existing workspace on **Legacy ZDR** can't select the **Enterprise Frontier Safeguards** card, so organizations with a Legacy Zero Data Retention arrangement choose that card while creating a new workspace.